PR Review Toolkit (`pr-review-toolkit`) is a plugin in Anthropic's `claude-plugins-official` repository that bundles six review agents for pull requests: comment-analyzer, pr-test-analyzer, silent-failure-hunter, type-design-analyzer, code-reviewer and code-simplifier. According to its README, every one of them gives structured, actionable output. Each agent identifies issues clearly, points to specific files and lines, explains why the issue is a problem and suggests improvements. The findings are prioritized by severity.